**The risk of an output shape**

An output shape is a response format specified to Claude so that it writes fewer tokens and finishes sooner. It carries a quality risk: the same constraint that removes narration can also remove content the task needs. A shape adopted for latency on the Claude API should be validated on an eval, a set of test tasks that checks the quality of the results.